Self-verification, meaning a model's checking of its own work during a task, should be requested explicitly in prompts for long-running Claude Fable 5 jobs. Who performs the check affects the result. Self-critique leaves the review to the same agent that produced the work. The alternative hands the review to separate verifier subagents, each beginning with a fresh context, and these tend to outperform self-critique.